The Messages API and Claude Agent SDK runtimes of Claude for commerce, Anthropic's open-source blueprint for a shopping agent and a merchant agent, are not tied to one platform. Each of these two runtimes can run against the Claude API, Amazon Bedrock, Claude Models on Google Cloud (Google managed), or Microsoft Foundry. Your own gateway is a fifth option. The deployment guide in the blueprint's GitHub repository shows where each path picks its platform and which model ID format each one expects.